**My laptop always has an Anthropic key exported in the shell. If my C# tool asks for a named profile, which one will it end up with?**

With the Anthropic C# SDK v13 (API version `2026-10-21`), it gets the profile. `AnthropicCredentials.Resolve(profile: "name")` now returns the named profile's credentials even when `ANTHROPIC_API_KEY` or `ANTHROPIC_AUTH_TOKEN` is set in the environment. This matches the general v13 rule for clients: when you pass one credential, whether `ApiKey`, `AuthToken` or `ClientOptions.Credentials`, that is the one used. No credential environment variable is read, and no profile on disk is consulted. Your exported key matters only to a client that was given no credential in code.